The `citations` array appears on individual `text` blocks of a Claude Messages API response that cites `search_result` blocks. Such a response is made of several `text` blocks. Those drawing on a search result list `search_result_location` objects with that result's `source` and `title`, while connecting blocks can omit the field.

```json
[
  {"type": "text", "text": "\n\n**Available plans:** "},
  {
    "type": "text",
    "text": "Acme Dashboard is available on the Starter plan.",
    "citations": [
      {
        "type": "search_result_location",
        "cited_text": "Acme Dashboard is available on the Starter plan at $10 per user per month.",
        "source": "https://docs.company.com/pricing",
        "title": "Pricing Plans",
        "search_result_index": 1,
        "start_block_index": 0,
        "end_block_index": 1
      }
    ]
  }
]
```